Lena administers a small agency's Claude Console account on prepaid billing. A friend at another prepaid shop mentioned that his company shares its coding sessions with Anthropic. Lena has clicked through her settings twice looking for a sign-up button and assumes she is missing something.

She isn't overlooking anything. The program her friend meant is the Development Partner Program, in which eligible organizations voluntarily share Claude Code sessions with Anthropic. For accounts on prepaid billing, the Claude Console doesn't currently offer an option to join it.

Her friend's company is in a different position because it has already joined. An authorized admin there can still leave through the Claude Console. That step deserves thought, since an organization that leaves can't rejoin from the Claude Console, and its previously shared data is retained for up to two years.